After a nightly run, a brewery's data analyst finds `batches.csv` empty in S3. Her agent's script had tried to add one line to the end of the file. The session runs on Claude Managed Agents on Amazon Bedrock (beta API), with the folder attached as an `s3_mount` resource whose `mount_as` is `read_write`. In such a folder a tool can create files, replace them and delete them, but it cannot append to a file or rename one. Any save that appends, renames or changes a file in place fails, and the failure can leave the file empty.

The safe pattern is to build the complete file elsewhere and then copy it into the mounted folder. She can tell the agent this through the resource's optional `instructions` field, which the model receives as context:

```json
"instructions": "Never edit files here in place. Build the full file elsewhere, then copy it in."
```